**`update_email_thread`**

`update_email_thread` is the operation ID for updating a specified email thread in the Zoom Mail API. Although its name says update, the request is a `POST` to a path ending in `/modify`, placed after the thread's ID. It is one of six operations under the Threads tag in the Mail reference that comes with the Zoom plugin's rest-api skill (anthropics/knowledge-work-plugins).

```
POST /emails/mailboxes/{email}/threads/{threadId}/modify
```